**Troubleshooting a Kubernetes database swap for self-hosted Claude Managed Agents**

These problems can appear while a restored backup, loaded as `<database>_restored`, is being swapped in for the current database.

**`echo "$server"` prints nothing.** The variable is filled by this lookup of the server's Deployment name:

```bash
server=$(kubectl -n cma-server get deployment -l anthropic.com/role=server -o jsonpath='{.items[*].metadata.name}')
```

Check which cluster `kubectl` targets, since an empty result can mean the wrong one.

**Components that you stopped are running again.** A deployment tool such as Argo CD can reverse manual changes while its automated sync is enabled. Turn sync off, and turn it back on only when everything runs again and the tool's source agrees with what you deployed. Then stop the components again. For the servers, the commands are:

```bash
kubectl -n cma-server scale deployment/$server --replicas=0
kubectl -n cma-server wait --for=delete pod -l anthropic.com/role=server --timeout=90s
```

**A rename fails because the database is in use.** The swap consists of two statements, run on the `postgres` database with a database administrator login:

```sql
ALTER DATABASE <database> RENAME TO <database>_upgraded;
ALTER DATABASE <database>_restored RENAME TO <database>;
```

Look in `pg_stat_activity` for remaining connections, a connection pooler's for example, and close them. Afterwards, repeat each statement that failed.

**`ANALYZE;` warns about system tables.** No action is needed. You run that statement after the renames, connected to `<database>` as `<role>` (both named in the server's connection string), so that PostgreSQL has rebuilt statistics for query planning.